**If I set `syncClaudeAiPlugins` to false in Claude Code, does it only stop future downloads? And can I commit it to the repo's `.claude/settings.json`?**

It does more than stop downloads. With `false`, Claude Code stops downloading the plugins enabled for your claude.ai account and also stops loading the ones already in `~/.claude/plugins/synced/`. When the value is in user or managed settings, Claude Code additionally moves those plugins to `~/.claude/plugins/.trash/`.

```json
{
  "syncClaudeAiPlugins": false
}
```

The project file `.claude/settings.json` is outside this key's scope. Put it in user settings (`~/.claude/settings.json`), local settings (`.claude/settings.local.json`), managed settings deployed by your organization, or a file passed with `--settings`. The key requires Claude Code v2.1.273 or later.